Removing a resource from a session on Claude Models on Google Cloud (Anthropic managed) uses a DELETE request, `DELETE /v1/sessions/{session_id}/resources/{resource_id}`, but `sessions.delete` does not authorize it. Google Cloud IAM checks the same permission it checks for adding or changing a resource, for sending events with `POST /v1/sessions/{session_id}/events`, and for modifying the session with `POST /v1/sessions/{session_id}`. All of these need `sessions.update`, which the Claude Admin and Claude User roles include.